**Q: I want to figure out how far I can trust Claude for my shop, but I don't know how to judge its answers. Where do I start?**

Start with a subject where you are the expert. Choose a domain you know so well that you would spot an error immediately if a vendor, supplier, or customer got it wrong. Your profit margin calculations, local zoning rules, or industry licensing requirements are good candidates.

Before you open a conversation with Claude or another AI assistant, write down:

- the topic itself
- two or three facts any decent source should get right
- one common misconception people have about it
- one thing about it that is tricky to explain well

These notes give you a low-stakes testing ground, because you can verify what the AI says against what you already know.